**Re-purchasing a Claude Pro, Max, or Ultra plan: which currency applies**

Re-purchasing a Claude Pro, Max, or Ultra plan on the web, after the earlier plan was marked to cancel and its term ran out, puts the returning subscriber on the same currency footing as a first-time buyer. The new plan uses the currency that new subscribers in that region would get. Where new subscribers in the region have several currency options, the returning subscriber gets those same options.